**Q: Wildcards in Claude Code permission rules: can I block every tool with one line, and can I allow every tool the same way?**

Blocking works and allowing doesn't. Claude Code 2.1.166 (June 6, 2026) added glob pattern support in the tool-name position of deny rules, and this pattern in a deny rule denies all tools:

```
"*"
```

Allow rules are stricter. They reject globs that aren't for MCP tools, so `"*"` can't serve as a blanket allow. The release also added a check that helps with typos: if a deny rule names a tool that Claude Code doesn't know, you get a warning at startup.